**Serving the demo under another hostname and seeing its traffic**

A systems administrator puts the telecom demo from Anthropic's anthropics/commerce-agents repository on an office machine so colleagues can reach it by hostname. She also needs to see what is sent to the model when an answer looks odd.

The example API answers to `localhost` and `127.0.0.1`. For any other name she sets `DEMO_ALLOWED_HOSTS`, a comma-separated list of additional Host values, which is unset by default.

Logging is controlled by `DEMO_LOG_LEVEL`. The default, `INFO`, writes one line per model call. `DEBUG` adds each request and response, which is the detail she is after:

```bash
DEMO_ALLOWED_HOSTS=demo.example.com DEMO_LOG_LEVEL=DEBUG python scripts/run_demo.py telecom
```

Both variables are read in `demo_common/host.py`, and the API picks them up at startup.